Players of a text-adventure game sometimes type a command and get a blank screen. The studio runs Claude Mythos 5 through the Messages API on Amazon Bedrock, and its workaround is to resend any empty reply three times.

One possible cause is a classifier refusal. Safety classifiers check requests and responses, and a declined request comes back as HTTP 200 with no answer or only part of one. On Amazon Bedrock, these refusals are available through the Messages API for eight models: Claude Fable 5.1, Claude Mythos 5.1, Claude Fable 5, Claude Mythos 5, Claude Opus 5.5, Claude Opus 5, Claude Sonnet 5.5 and Claude Haiku 5.5.

The game should check `stop_reason` before reading the content. When the value is `refusal`, it can send the same request to another model, which can usually answer because each model has its own safeguards. Amazon Bedrock (bedrock-runtime) is a separate platform with a different list.